**Searching and Managing Pinecone Indexes from Claude Code: Command or Plain Request**

A developer who has the Pinecone plugin for Claude Code can work with Pinecone vector indexes by typing a slash command or by asking Claude in natural language. The two routes differ in what the developer types.

| | Slash command | Direct request |
|---|---|---|
| What is typed | `/pinecone:query` | A sentence addressed to Claude |
| Purpose | Searching indexes interactively | Tasks such as listing or creating indexes |
| What the user supplies | An index name, a namespace and, optionally, a reranker | The request in plain words |
| Example | `/pinecone:query` | "list my Pinecone indexes" |

With `/pinecone:query`, the reranker is the one input that can be left out. The direct route has no command to remember. A second sample request from the plugin's listing is "create a new index for my embeddings model."

The plugin also opens up the Pinecone MCP (Model Context Protocol) server, which gives Claude tools for creating, describing, upserting to and querying indexes. There are seven of them. `create-index-for-model` and `upsert-records` are named for creating an index and writing records. `search-records` and `rerank-documents` are named for searching and for reordering results. The remaining three, `list-indexes`, `describe-index` and `describe-index-stats`, are named for listing and describing indexes.